Under the Zoom classic OAuth scopes `webinar:write` and `webinar:write:admin` come the APIs for changing polls, surveys and branding. They create, update and delete webinar polls, and they update and delete a webinar survey. For branding, they create, update and delete name tags, upload and delete the wallpaper, and upload, delete and set the default virtual background. The partner-built Zoom plugin's classic scopes reference, in Anthropic's knowledge-work-plugins repository, gives this mapping.